**Q: Why bother with Claude for catching violent comments? Wouldn't matching on words like "killed" do the job?**

Word matching goes wrong in both directions, because effective content moderation depends on a nuanced understanding of language. Take "This movie was great, I really enjoyed it. The main actor really killed it!" It should be allowed, since "killed it" is a metaphor and indicates no real violence. Now take "Delete this post now or you better hide. I am coming after you and your family." It never mentions violence explicitly, yet it should be flagged. Simple pattern matching often has difficulty with tone, intent and context, while Claude offers semantic understanding along with quick decisions. Both comments make useful test examples when you prepare a moderation system built on Claude.